A source with a `chart` field is what Argo CD releases before 3.1 use for the Claude Enterprise MCP tunnel chart. This kind of source accepts only a version, so it has no place for the digest of the chart that you verified. To pin the chart anyway, copy the verified chart into a registry that you control and that has immutable tags, then set the exact version in the source.